**`Voice dictation is turned off by your organization`**

The message `Voice dictation is turned off by your organization` appears in Claude Code in VS Code. It states that the organization has switched voice dictation off. The step to take is to ask your administrator whether voice dictation is available for your organization. This message is separate from the `Dictation error` messages, which concern the connection to the speech service.